**When does a C# AWS client start sending a bearer token?**

The header change reaches AWS users of the Anthropic C# SDK through a specific package release. Core settings switch to `Authorization: Bearer` in v13, for Claude API version `2026-10-21`: `ApiKey` on `AnthropicClient` or `ClientOptions`, and `ANTHROPIC_API_KEY`. No switch happens for `MantleAwsClientOptions`, whose `ApiKey` was already a bearer token, or for `AnthropicFoundryApiKeyCredentials`, which stays on `x-api-key`. `ANTHROPIC_AWS_API_KEY` and `ApiKey` in `AwsClientOptions` switch in the `Anthropic.Aws` release that depends on v13.